Mechanics at a chain of car-repair shops ask a diagnostic chatbot questions, and the same service manuals travel with every request. The team has a Claude API limit of 2,000,000 input tokens per minute (ITPM) and wonders whether growth means asking for a bigger one.

Prompt caching may be enough. Tokens read from the cache do not count toward the default ITPM limit, so the cache hit rate determines how far the limit stretches. At an 80 percent hit rate, a 2,000,000 ITPM limit can effectively carry 10,000,000 total input tokens per minute: 2M uncached plus 8M cached.

The budget still needs a line for those 8M tokens. Cached tokens are billed at the cache read rate, which is a fraction of the base input price and differs by model. Caching the manuals raises real throughput with no change to the rate limit itself.